Orange has two meanings among the labels drawn during a Claude Security scan, and the letter on the label tells them apart. Next to an `F` number, orange identifies a finding rated high; next to a `C` number, it identifies a candidate that has been confirmed. The remaining finding colors are red (critical), yellow (medium) and blue (low). These labels appear on the code map that `claude-security --tui` shows.